A repository kept on GitHub or GitHub Enterprise Server can be checked out by sessions in a Claude Code self-hosted environment, the Team and Enterprise public beta that runs cloud sessions inside your network. A repository on a different git host depends on how the session is launched. The launch method that permits another git host is a terminal dispatch with `--environment`, which has its own requirements to meet.